**Compliance Access Keys and the Connectors API beta**

A Compliance Access Key carrying the `read:compliance_org_data` scope gained a new use on December 9, 2026: reading an organization's connectors and connector requests. The reads went through the Connectors API, which belongs to the Admin API and was in beta for Claude Enterprise organizations. Separately, approvals, denials, and blocks made by Enterprise Admin API keys were recorded in the Activity Feed of the Compliance API.